**Q: When a Claude for Manufacturing skill builds my dashboard and also updates a memory page, the dashboard is what should open at the end, correct?**

Correct. You see the artifact that was published last, so the plugin's `shared/replies.md` sets the order. A run that publishes its own result (a dashboard, a register or a report page) and also saves the setup, rates or Open work page saves that page first and publishes the result last.

Sometimes the order can't be kept, as on a first run that needs the result's URL for the `## Dashboards` block. The skill then finishes by opening the result with the `Artifact` action `open`, or the same call in `mcp__claude-artifacts__*`, and ends the reply with the result's link. It never ends on a memory page unless saving it was the whole request.